Wei, a graduate student studying how agents delegate work over the Model Context Protocol (MCP), searches for the chat channel and code repository of the MCP Agents Interest Group. He tries names ending in "ig", since the group is an Interest Group, and then doubts the "wg" names he comes across.

The "wg" names are the correct ones. The MCP Agents Interest Group uses the Discord channel `#agents-wg`, and its group repository on GitHub is modelcontextprotocol/agents-wg, at https://github.com/modelcontextprotocol/agents-wg. The group was first chartered on 2026-08-04 as the Agents WG (Working Group) and was converted to an Interest Group on 2026-10-16, and its current charter lists both the channel and the repository under `agents-wg`. Wei can use those two places to follow the group, and meet.modelcontextprotocol.io to find its meetings.